Moving a Retrieve a Memory call between the Claude API, Claude Platform on AWS, and Google Cloud (Anthropic managed) changes the URL and the authentication in the example requests, but the version and beta headers stay identical. On all three platforms, the examples for this beta endpoint send `anthropic-version: 2026-10-21` along with the beta header `anthropic-beta: agent-memory-2026-07-22`.